Adding Zoom's browser video library to a project takes one install command and one import when following the route recommended by the Zoom plugin's `video-sdk/web` skill for Claude. That route is npm. The command `npm install @zoom/videosdk` fetches the Zoom Video SDK for Web, and the application code then brings it in as `ZoomVideo`:

```javascript
import ZoomVideo from '@zoom/videosdk';
```

The package to remember is `@zoom/videosdk`.